**What `web_search` and `web_fetch` do on an unsupported provider**

When the inference provider or gateway format of a self-hosted Claude Managed Agents server doesn't support `web_search` or `web_fetch`, the agent simply runs without that tool. Nothing fails, and the tool remains in the agent's definition, so reading the definition won't reveal the gap. `bedrock`, for example, supports neither tool. Web access for such agents has to come from a custom tool or an MCP server.